**The Changes card**

The **Changes** card sits in the panel beside the chat in a Claude Code cloud session. After Claude pushes its changes to a branch, the card shows lines added and removed, such as `+42 -18`, and a click on those counts opens the diff view. When the panel is hidden, click **Activity panel** or **Show session rail** in the session's title bar. Should neither button be visible, open the title bar's **⋯** menu, select **View options** or **More > View options**, and then **Show session rail**.